A developer who sends Claude's thinking blocks back to the Claude API in later requests has no need to strip any of them by hand. Which blocks stay in the context is decided by the model that receives the request. Some applications want different behavior, such as removing blocks on a model that retains them, or retaining blocks on a model that discards them. The tool for both cases is thinking block clearing, whose reach extends to progress updates as well as thinking blocks.